**Preventing deviation after a summary**

If the user's instructions are lost during compaction (replacing history with a summary), the agent deviates from its task, Anthropic warns. The safeguard is word-for-word preservation, backed by a preliminary analysis in which the model pulls out each instruction and constraint, decides whether the work is a repeatable workflow, and traces the actions in order. Both appear in `COMPACT_PROMPT`, the example in "Best practices for computer and browser use with Claude" (May 13, 2026), whose first summary section reads:

```
1. USER INSTRUCTIONS:
   - Complete initial task definition (verbatim when possible)
   - ALL specific requirements and criteria
   - Every "DO NOT", "ALWAYS", "MUST" instruction
   - Any corrections or feedback that changed the approach
```